**Sending one fixed token to an MCP server**

When a Model Context Protocol (MCP) server expects the same header on each request, such as an authorization token, a Claude for Government administrator can enter that value once on the connector. After saving, the securely stored value displays only as `••••`. The administrator should know that it is still delivered to the app of every member who gets the connector. The **Authentication** option that behaves this way is **Header (shared secret)**.